# Questions and Answers: Training, the Anthropic API and the Workbench

**Our application calls the Anthropic API. Are the prompts and responses used to train models?**
Not by default. The Anthropic API is a commercial product, like Claude for Work and Claude Gov, and Anthropic by default does not use inputs or outputs from these products for training. The exceptions are explicitly reporting feedback or bugs and otherwise choosing to allow Anthropic to use the data.

**If someone on the team submits feedback, what may Anthropic do with it?**
Anthropic may apply it to four purposes, as permitted under applicable laws: training its AI models, studying user behavior, conducting research and analyzing the effectiveness of its services.

**How is feedback switched off in the Workbench?**
Go to **Settings -> Privacy**. Only Org Admins have access to this page, so a developer without that role needs an Org Admin to make the change.

**One developer runs Claude Code from a Max account. Does the commercial default describe that use?**
That use falls under the consumer category. Claude Free, Pro and Max are consumer products, and a separate Anthropic Privacy Center article covers them, including the case where accounts on those plans use Claude Code. The default of not training on inputs and outputs described above is stated for commercial products.

**Whom do we contact with a privacy question?**
Anthropic's Trust Center and Commercial Terms explain how to reach Anthropic on a privacy-related topic. They also give more information about using an Anthropic commercial offering.